A university lab runs a mix of older Macs and Windows PCs, and its technician, Hana, wants to know which installed SSH programs Claude Desktop on 3P can use for remote Code sessions.

The program she names in the `sshClientPath` key must be OpenSSH 7.6 or newer. On Windows the path must point to an `.exe`, so a batch-file wrapper will not do, and Windows normally needs Microsoft OpenSSH 9.4 or newer.

A Windows PC without that version can still connect. If the `sshTransport` key, which chooses the SSH connection engine, is unset or `auto`, the app's built-in SSH library makes the connection. Hana checks versions first and delivers `sshClientPath` only to machines that have the program, because SSH sessions fail when the named program is missing.